**Worked example: setting up elements for a three-count complaint**

Suppose a complaint pleads defamation, tortious interference with contract, and intentional infliction of emotional distress. Counsel using the claim-chart skill in Anthropic's litigation-legal plugin would start from the matching baseline templates and confirm each against the jurisdiction's pattern jury instruction or statute, which controls.

**Count one, defamation (libel / slander).** The baseline comes from Restatement (Second) of Torts § 558 and the CACI 1700 series of California pattern instructions. It has four elements: a false statement of fact rather than opinion, publication to a third party, fault, and damages, where per se categories may obviate special damages. The fault element depends on the plaintiff. A private plaintiff on a matter of public concern maps to negligence, while a public figure or public official maps to actual malice under *New York Times Co. v. Sullivan*, 376 U.S. 254 (1964). Counsel then checks the template's warnings: per se / per quod distinctions vary, some states require a retraction demand first, and many states' anti-SLAPP statutes change the burden at an early stage.

**Count two, tortious interference with contract.** Restatement § 766 and CACI 2201 yield five elements: a valid contract between the plaintiff and a third party, the defendant's knowledge of it, intentional acts designed to induce breach or disruption, actual breach or disruption, and damages.

**Count three, intentional infliction of emotional distress.** Under Restatement § 46 the list is extreme and outrageous conduct; intent to cause, or reckless disregard of the probability of causing, severe emotional distress; severe emotional distress; and actual and proximate causation.

The chart's `_elements` sheet should record each template used, the instruction or statute consulted, and any jurisdiction-specific modifications.